Forward compatibility explains a design choice that can surprise Java developers: `Model` in the Anthropic Java SDK has constants such as `Model.CLAUDE_OPUS_5`, yet it is an open class. The risk being avoided is a runtime exception at the moment the Claude API starts responding with a value that did not exist before. The construct that carries this risk, and that the SDK leaves out, is the plain Java `enum` class.